**An agent that triages tickets and judges escalation**

Triaging tickets, answering on the basis of a knowledge base and judging when to escalate make up one use case in Anthropic's Agent SDK workshop. Participants from support, CX or customer-facing product work are the intended audience for it. To build that agent from the workshop's pre-built tools and sub-agents, choose the `customer-support/` breakout in the `02-breakouts` part of `anthropics/agent-sdk-workshop`.